**We push a configuration profile to our Macs for Claude Desktop. How much of it does Claude Duet for Mac pick up? I'm hoping the tool policies and proxy carry over.**

Only part of it carries over, and those two items don't. Computer use (beta) and folders in Claude Duet for Mac follow three kinds of limits from Claude Desktop's configuration profile: the computer use limits, the folder limits, and the organization limits. They don't follow that profile's tool policies. Claude Duet also doesn't read Claude Desktop's other keys, and proxy settings are among the ones it ignores. To apply other settings to Claude Duet, deploy a second profile for the preference domain `com.anthropic.aibo.macOS`.